**Where does my API key go in a project made by `/new-sdk-app`, and where do I get one?**

During environment setup, the `/new-sdk-app` command from the agent-sdk-dev plugin has Claude create a `.env.example` file for your Claude Agent SDK application. The file contains a placeholder value for the key:

```
ANTHROPIC_API_KEY=your_api_key_here
```

The variable name to use is `ANTHROPIC_API_KEY`. Claude also adds `.env` to `.gitignore`, so Git ignores a file of that name. For the key itself, the command directs Claude to explain how to get one from https://console.anthropic.com/, and how to set it is among the next steps Claude provides once setup is complete and verified.